A Claude for Government member signs in without trouble, yet Claude Desktop shows no models. An organization owner can open Users in the admin view and check the member's Seat tier dropdown. Picking a tier there takes effect immediately, though the member sees the models only on the next start of Claude Desktop. Sign-in with no models is what happens while a member's seat tier is Unassigned.